**Q: I'm new to retail IT. Does Anthropic's AI readiness assessment consider whether our systems hold up over the holidays?**

Yes, through a dimension called peak season resilience, one of eight in the readiness matrix of Anthropic's Enterprise AI Transformation Guide for Retail. Systems that strain during holidays and depend on manual scaling score 1-2, the "Building foundation" level. A retailer with some cloud infrastructure and planned capacity scores 3-4, the "Growing capability" level. The highest level, "Transformation ready" at 5-6, describes auto-scaling together with proven Black Friday/Cyber Monday performance.